A hobbyist is wiring a smart-mirror display to Claude, assembling each HTTP request by hand on a tiny home server with no SDK. She has added her credential and assumes the header list is finished.

Authentication alone isn't enough. Each direct HTTP request that calls Claude through the Claude API must carry two more headers: `anthropic-version`, which states the API version, and `content-type`, set to `application/json`. With `2026-10-21` as an example version, the set looks like this:

```
Authorization: Bearer <token>
anthropic-version: 2026-10-21
content-type: application/json
```

The `<token>` is an access token or a Developer API key. A Developer API key scoped to the organization also calls for an `anthropic-workspace-id` header. Anthropic's client SDKs send the authentication, version and content-type headers automatically, so only direct HTTP callers write those three themselves.